External key routes under `/v1/organizations/external_keys` are the Admin API's way to manage encryption keys on Claude Platform on AWS. For example, `POST /v1/organizations/external_keys` registers a key and is authorized by the `RegisterKey` IAM action. These routes are one option of two: the Claude Console also lets you register encryption keys and attach them, so those two tasks can be done without calling the API.